Bigdata.com, listed in the Claude marketplace, says that it grounds financial research in licensed, cited content spanning 25+ years. According to its listing, this content includes 300+ premium news sources, and Benzinga and MT Newswires are the two that it names. Both figures, the 25+ years and the 300+ news sources, are Bigdata.com's own claims.